Each morning Daniel, an operations analyst, wants one view of the cases up for review across the organizations his team works with on the Claude API. His first pull surprises him because it includes cases that were already closed.

He is calling List Review Cases, a beta endpoint of the Claude API:

```http
GET /v1/compliance/review/cases
```

It lists the review cases of every organization that the API key can reach, newest first by default. The closed entries are expected: both open and closed cases are returned unless `status` is set. Setting `status` is how Daniel changes that default.

When one entry needs a closer look, he reads it alone with Get Review Case, putting its ID in place of `{case_id}`:

```http
GET /v1/compliance/review/cases/{case_id}
```